A session in Claude Managed Agents does not bring its own agent into being; it points to one that was made earlier. TypeScript code can express that pointer as only an ID, `agent: agent.id`, or as an object that also carries the version, `agent: { type: "agent", id: agent.id, version: agent.version }`. Either value goes to `client.beta.sessions.create`, and the `agent` variable in both is the result of a completed `client.beta.agents.create()` call.